# Troubleshooting: 400 errors after changing a message thread's settings

Message threads (beta, Claude Messages API) store a conversation on the server for a short time. A create request starts the thread with the full conversation, and continue requests send only new messages. Two different 400 errors appear when settings change midway.

**Symptom: `thread_fingerprint_mismatch` on a continue request.**
A fixed field, one that must stay identical on all requests of the thread, has a different value than before. `model`, `thinking` and `tool_choice` are examples. Read the error, because it lists the fields involved. If the change was accidental, restore the earlier value. If it was intended, send the whole conversation in a fresh create request with the new value.

**Symptom: a 400 on a create request that carries a new `system` or `tools`.**
Starting a new thread with the full conversation is the right way to change the system prompt or the tool list. On certain models, though, the change invalidates the `thinking` and `redacted_thinking` blocks from earlier turns, and the create request can be rejected. The affected models are:

- Claude Fable 5.2 and Claude Fable 5.1
- Claude Mythos 5.2 and Claude Mythos 5.1
- Claude Opus 5.6 and Claude Opus 5.5
- Claude Sonnet 5.6 and Claude Sonnet 5.5
- Claude Haiku 5.5

The fix is to strip every `thinking` block and every `redacted_thinking` block from the conversation before sending it. Removing one type and keeping the other is not enough. The cost is that the model, Claude Opus 5.6 for instance, writes its next answer without the reasoning those blocks held.